A learning and development coordinator is fielding more and more questions from engineers who have just received an AI coding tool. She is weighing whether to hire an outside training firm or to draw on the developers who tried the tool first.

Anthropic's article "How to scale agentic coding across your engineering organization" favors the second option. It recommends that the pilot group, the developers who used the tools first, transition to an advisory role as more people use them. In that role they can run workshops, create educational content and serve as resources when others encounter challenges.

According to the article, this approach tends to work better than external training programs. Internal champions understand the organization's specific environment and can provide relevant examples from actual projects. They also speak the organization's language and know its particular pain points.